To work with the Monk Finance Platform from Claude, a user can add the MCP server built for that platform. The server appears in the Claude plugin marketplace under the name Monk, at the address claude.com/marketplace/plugins/monk, and the listing there offers an "Add to Claude" option for connecting it.